`agent_with_overrides` is a form of the `agent` parameter used when creating a Claude Managed Agents session. It lets the session override `model`, `system` and `tools`, and the override holds for that session only. These three settings are normally defined on the agent object, as in this PHP SDK call that sets two of them:

```php
$agent = $client->beta->agents->create(
    name: 'Coding Assistant',
    model: 'claude-opus-5-6',
    system: 'You are a helpful coding assistant.',
);
```